Importing `package.json` from each package became supported in Anthropic's TypeScript SDK repository (anthropics/anthropic-sdk-typescript) according to the release notes of the google-cloud-sdk package, which recorded the feature on 2026-12-09. Code that needs to import the google-cloud-sdk package's `package.json` relies on the release that added this support, and that release was version 1.2.0.